Six circumstances are offered as possible grounds for ending or suspending a trial: a finding of futility, a finding that the primary endpoint has been met, data that are not sufficiently complete and/or evaluable, insufficient compliance with protocol requirements, efficacy shown strongly enough to warrant stopping, and unexpected, significant or unacceptable risk to participants. Other grounds can apply too, since the wording is "include, but are not limited to." The list appears in the example text for Section 10.1.2, Study Discontinuation and Closure, of the FDA protocol template in the clinical-trial-protocol skill in anthropics/healthcare.